No Anthropic API key appears in the curl request that updates a Managed Agents session on Claude Platform on AWS. AWS credentials prove the caller's identity instead: `--user "$AWS_ACCESS_KEY_ID:$AWS_SECRET_ACCESS_KEY"` hands curl the key pair, and `--aws-sigv4 "aws:amz:$AWS_REGION:aws-external-anthropic"` tells it to sign with them. When porting a beta Update Session call (`POST /v1/sessions/{session_id}`) from `api.anthropic.com`, the Bearer header is dropped in favor of these options. The signing method they invoke is AWS SigV4.